**`.claude-plugin/plugin.json`: location of the Claude Code plugin manifest**

`.claude-plugin/plugin.json` is the path, relative to the plugin root, at which a Claude Code plugin's manifest is saved. The plugin root is the top-level directory of the plugin. The `.claude-plugin/` directory is meant for the manifest, and every other file belonging to the plugin goes at the plugin root. Component directories follow that rule too: `skills/`, `commands/` and `hooks/` sit beside `.claude-plugin/`, never within it.